# Questions about AWS and Google sign-ins on Claude Desktop SSH hosts

In a Claude Desktop SSH remote session, Claude Code runs on a remote host and can use an AWS or Google sign-in there to reach the model provider.

**My card says `Couldn't start Claude Code on <host>` and shows a command. Where do I run it?**

On the host. Starting with Claude Desktop 20.12914.0, the app shows this when the host lacks an AWS or Google sign-in that fits. The card may instead tell you where the Google credentials file goes. Do what it names, then select **Try again**.

**Why does a colleague's card end in `to AWS` while mine says `Claude Code on <host> couldn't sign in to your model provider`?**

It is the same card, and earlier versions used the AWS wording. Claude Code either got no working credentials from the host's sign-in or had its request refused by the provider.

**How do I clear that one?**

1. In a terminal on the host, verify that the AWS profile or the Google credentials file is present and has permission for your provider.
2. Repeat the AWS or Google sign-in on the host.
3. Select **Try again** in Claude Desktop.

**Can a session that a launcher started switch to the host's sign-in?**

Under specific conditions, yes. A launcher is a program that the host names to start Claude Code. In Claude Desktop 18.57950.1 or later, if the host's managed settings named that launcher and now name none while `claudeCodeProcessWrapperEnabled` is on, you get `Continue without your organization’s launcher?` in place of "This session needs your organization's launcher". Choosing **Continue without launcher** moves the session to the host's AWS or Google sign-in permanently, outside any sandbox the launcher set up.